**Glossary: permission fields on Managed Agents events**

These terms describe how Claude Managed Agents (beta) records the permission check for a tool call.

**Tool-use event.** One of `agent.tool_use`, `agent.mcp_tool_use`, or `agent.custom_tool_use`. Each records how its call was checked, whichever permission policy applied.

**`evaluated_permission` (top level).** The result of the check, with three possible values: `"allow"`, `"ask"`, and `"deny"`. Amazon Bedrock has one exception, where an `agent.custom_tool_use` event includes the field only if one of the agent's custom tools sets a `permission_policy`.

**`evaluation`.** An object whose `type` gives the resolved policy behind the result. `{"type": "always_allow"}` accompanies `"allow"`. `{"type": "always_ask"}` accompanies `"ask"` and shows that the call paused for your approval. The type `"auto"` marks a call that the server evaluated itself.

**`evaluated_permission` (nested).** The server's determination inside an `evaluation` of type `"auto"`. Its `type` repeats the event's top-level outcome.

**`reason_code`.** A value in that nested object, recorded under `auto` when the outcome is `ask` or `deny`. An allowed call has none, and its `evaluation` is simply `{"type": "auto", "evaluated_permission": {"type": "allow"}}`. Your client can branch on the code and keep it in audit records. It is not text to show to end users. Clients should tolerate a code they do not recognize.

**Older event.** An event recorded before the `evaluation` field was introduced, which therefore omits it. The policy can be inferred from the outcome: read `"allow"` as `always_allow` and `"ask"` as `always_ask`.